**Q: Our Claude Code allowlist contains only `"claude-opus-5"`, yet developers can select Opus 5.5. I thought a full ID pinned exactly one version?**

By default it doesn't. A model ID entry in `availableModels`, the setting that restricts which models users can select, also permits later versions that extend the ID, so `"claude-opus-5"` lets Opus 5.5 through.

You have two ways to tighten it. Use `deniedModels` to block a particular version, for example `"deniedModels": ["claude-opus-5-5"]`. Or set `availableModelsMatch` to `"exact"` so that each model ID entry permits only the version it names. Both keys require Claude Code v2.1.283 or later and work only in managed settings; elsewhere Claude Code ignores them with a warning.